**Q: What does the MCP Infrastructure Working Group actually produce? Specs, like the protocol people?**

No specs. The Infrastructure Working Group of the Model Context Protocol (MCP) project has three kinds of deliverables: working infrastructure, automation repositories, and documentation for using and maintaining them. Protocol and SDK design are outside its scope, as are release decisions and website content.

The group builds and maintains MCP's shared infrastructure and automation so that routine administration becomes self-service for maintainers and contributors. Its output is therefore systems that run, repositories that hold the automation, and written instructions that explain both how to use those things and how to keep them maintained.